**Why does the Claude API reject calls from my Managed Agents sandbox?**

*My agent runs a script in its cloud sandbox that calls the Claude API, and some of those calls get refused. Is that a bug?*

Check the sandbox's networking mode first. In Claude Managed Agents, which is in beta under the header `managed-agents-2026-04-01`, the Claude API rejects some calls that come from cloud sandboxes with `limited` networking. That restriction is a likely explanation for what you see. It covers certain calls rather than every call, which is why only part of your traffic fails. To keep a restricted call working, find it in your sandbox code and move it out of the sandbox.